An `org:admin` token for the Claude API can end up at a proxy or gateway if the shell is configured to route through one while Terraform manages organization resources. The beta `anthropics/anthropic` provider can deliver the token to the address found in the environment. Preventing this means removing one variable for every Terraform command, not just the first. That variable is `ANTHROPIC_BASE_URL`:

```bash
env -u ANTHROPIC_BASE_URL terraform plan
env -u ANTHROPIC_BASE_URL terraform apply
```